A physiotherapist records exercise videos between appointments. Filming is the quick part. What piles up is everything around it: naming the video, writing what to say, cutting short versions, finding filler footage and answering viewers.

According to its Claude marketplace listing, the vidIQ connector includes content-creation workflows for these steps. The listing says it lets Claude generate titles, scripts, clips and comment-reply drafts. It can also find stock B-roll, which is supplementary footage cut in around the main shot, compose and edit media, and render motion graphics.

His backlog lines up with that list. A script covers what to say, a title names the video, clips are the short versions, and stock B-roll is the filler footage. For viewer comments the listing promises reply drafts, so what he gets there is draft text.